# Worked example: discovery plus one script in an MCP host

A user asks an agent to file a ticket for each unique error logged in the past hour. The agent's Model Context Protocol (MCP) host combines two patterns. Progressive discovery loads tool definitions into context only when needed, and programmatic tool calling has the model write a sandboxed script that calls tools.

**Discover.** The model uses a discovery tool such as `search_tools` to identify `logging_getLogs` and `ticketing_createIssue`, then loads their schemas.

**Write one script.** Both tools are called in a single execution pass (TypeScript):

```typescript
const logs = await logging_getLogs({
  level: "error",
  since: Date.now() - 3600000,
});
const messages = new Set(logs.entries.map((l) => l.message));
for (const message of messages) {
  await ticketing_createIssue({ title: `Error: ${message}`, priority: "high" });
}
console.log(`Filed ${messages.size} tickets`);
```

**Approve.** To avoid a prompt on every loop iteration, the host may ask for a categorical grant: "allow `ticketing_createIssue` for this script run". The host's broker, which relays sandbox calls to servers, must still check each individual call against that grant.

**Execute.** Each function call is intercepted in the sandbox and routed through the broker to the right MCP server. The log entries stay out of the model's context, and only the final `console.log` line returns.

**If it fails midway.** Say an uncaught error ends the script after three tickets. The host should surface that error as the script's result so the model can correct itself, and the model is responsible for reporting the side effects already committed.

Used together, the patterns minimize tokens spent on tool definitions and tokens spent on tool results.